**Which grant setup request carries an extra beta**

A developer giving an agent MCP access through workload authorization grants declares the MCP server, creates a vault, and adds a credential of type `wag`. Just one of those calls to self-hosted Claude Managed Agents requires an additional beta value: the `POST` to `/v1/vaults/{vault_id}/credentials`. The other setup requests can go without it. That value is `self-hosted-2026-12-01`, sent together with `managed-agents-2026-04-01`. Grants themselves are a beta feature.